Under `capabilities`, the Models API on Claude Platform gives a model a `thinking.types` entry, written in full as `capabilities.thinking.types`. It reports the thinking type values that this particular Claude model accepts. Thinking is the reasoning Claude does before it answers, and a request chooses its kind with `thinking.type`. When a thinking configuration is rejected or behaves unexpectedly, read this field for the model in the request and compare it with the type you sent.